**Running a multi-step process the same way each time**

Walking a user through use case definition, frontmatter generation, instruction writing and validation is the job of skill-creator, an interactive skill for making new Claude skills. Processes like this, with several steps and a method worth keeping consistent, sometimes spanning more than one MCP server, suit skills built on validation gates between steps, reusable templates, built-in review with improvement suggestions, and loops of iterative refinement. Anthropic's guide to building skills for Claude groups them under workflow automation and offers skill-creator as the real example.